**One hook for every requested model change**

A Claude Code user can change model by typing `/model <name>`, using the `/model` picker, pressing `Option+P` or `Alt+P`, or editing Model in `/config`. Enabling fast mode counts too, but only if it alters the session's model. An Agent SDK host or Remote Control can ask for the change with `set_model`, or with an `apply_flag_settings` request that changes the model. All of these routes pass through the PreModelSwitch hook event before the switch is applied, from v2.1.251 onward.